**Writing the version floor into a dotfiles repo**

Svetlana, a backend developer, keeps her configuration in files under version control. She wants her native Claude Code installation to follow the steadier update track without losing ground, and she wants that choice written down instead of clicked in a menu.

She can pin `minimumVersion` by hand. In her shell she runs `claude --version` and takes the number at the start of the output, here 2.1.323. In a single edit to `~/.claude/settings.json`, she sets that number as the minimum and selects the stable release channel:

```json
{
  "autoUpdatesChannel": "stable",
  "minimumVersion": "2.1.323"
}
```

Background auto-updates and `claude update` now refuse anything older than 2.1.323. Her installation remains on that version until the stable channel serves a newer one.